**The anatomy of a /deposition-prep outline**

The litigation-legal plugin in Anthropic's claude-for-legal GitHub repository includes a skill called `/deposition-prep`. In Step 4 of its workflow, the skill has Claude write the deposition outline by filling in a markdown template with three layers: a header, five numbered sections and supporting material.

At the very top sits a work-product header. Its wording is taken from the "## Outputs" section of the plugin config and differs by the user's role. The title and six fields follow:

```markdown
# Deposition Outline: [Witness Name]

**Date:** [depo date]
**Witness role:** [title, relationship to case]
**Witness posture:** [adverse / friendly / neutral / 30(b)(6) or state equivalent] — drives question form
**Applicable deposition rules:** [FRCP 30 / state rule / local rule / standing order — with pinpoint cites] `[UNCERTAIN — verify currency]`
**Why we're taking this depo:** [one sentence — the goal]
**Theory connection:** [how this witness fits the case theory]
```

Posture describes how the witness stands toward the deposing side, and 30(b)(6) refers to a corporate representative.

The numbered sections come in a set order: I. Background, II. a good-fact topic, III. a bad-fact topic, IV. impeachment material, and V. the pivot fact sequence. The pivot fact is the fact that the case turns on.

Three unnumbered parts come after section V. The exhibit list is a table with the columns #, Bates, Description and Used in section, where Bates is the document's Bates number. Marker discipline defines the inline flags for unconfirmed points and pending cites. Notes for the attorney collect whatever the outline does not capture, such as witness demeanor notes and strategic calls to make in the moment.